The `violations` array is what the batch content moderation prompt asks Claude to fill in. The prompt says "Respond with ONLY a JSON object" and supplies this format:

```
{
  "violations": [
    {
      "id": <message id>,
      "categories": [list of violated categories],
      "explanation": <Explanation of why there's a violation>
    }
  ]
}
```

The array lists the messages in the batch that contain violations. Each entry names the message by `id`, gives the unsafe `categories` it violates, and carries an `explanation`.